# Decision guide: which Claude Code file should you edit?

Every file in this guide works at project scope (in the repository) or at global scope (in `~/.claude/`, for all projects on the machine). Start from the change you want.

**Claude should know your conventions.** Write them in `CLAUDE.md`, whose instructions load in every session. If the guidance concerns a single topic, give it a file in `rules/*.md`, which can optionally be path-gated so that it loads for matching files. Commit the project copies of both.

**A tool call must be allowed or blocked.** Edit `settings.json` and use `permissions` or `hooks`. Claude reads `CLAUDE.md` as guidance, whereas these settings are enforced whether Claude follows them or not.

**A script has to run before or after tool calls.** That is the job of `hooks` in `settings.json`.

**The session needs environment variables.** Put them under `env` in `settings.json`. The same file also carries model defaults.

**You keep retyping the same prompt.** Create `skills/<name>/SKILL.md`. You can invoke the skill as `/name`, and Claude can invoke it automatically. A file in `commands/*.md` is a single-file prompt built on the same mechanism.

**The job calls for many subagents driven by a script.** Use a dynamic workflow in `workflows/*.js`. Claude writes these scripts, you save them from `/workflows`, and each saved one runs as a `/<name>` command.

**Responses should be formatted differently.** Add a file in `output-styles/*.md`. An output style is a custom instruction set that adjusts how Claude works.